**A sampling request fails: does the MCP client report back?**

Suppose an MCP client hits an error partway through handling a server's request for an LLM completion. Sending the original call again with an error message attached is unnecessary, because nothing on the server side is waiting to hear the outcome. That behavior comes from the `InputRequiredResult` pattern used by Sampling in the Model Context Protocol. The `2026-07-28` revision also deprecates Sampling, and existing implementations SHOULD migrate to integrating directly with LLM provider APIs.